**Q: My code-review subagent in Claude Code needs to think harder than my main chat. Which frontmatter field turns on extended thinking just for that one?**

No field does that. A Claude Code subagent, meaning a specialized assistant that handles a task in its own context window, inherits the extended thinking configuration of your main conversation. Claude Code has no per-subagent thinking setting, so your reviewer gets the same thinking setup as the conversation you're working in. To change how subagents use extended thinking, change the main conversation's configuration and they will inherit it.

Effort is a separate control that you can set per subagent. The `effort` field in a subagent's definition runs that subagent at its own effort level.